**`prices` in the hillclimb state file**

`prices` maps a model name to its input rate (`in`) and output rate (`out`). It is an optional key of `_state.json`, used by the `/claude-api hillclimb` workflow for iterating on a Claude-powered app against an eval. The companion key `perf_fields` lists performance measures, each with `id`, `label` and `unit`.

```json
"perf_fields": [
  {"id": "cost_usd",  "label": "Cost",    "unit": "$"},
  {"id": "latency_s", "label": "Latency", "unit": "s"}
],
"prices": { "my-custom-model": {"in": 2.0, "out": 8.0} }
```